**Choosing where Claude Managed Agents sessions run**

To run agent work on your own infrastructure, you use `ant beta:worker` and set `config.type` to `self_hosted`; to let Anthropic manage the sandbox, you set it to `cloud`. Either way, many sessions (running agent instances) can point at one reusable definition, yet no two of them share files, because each starts in a new, isolated container. Edits to that definition are not versioned, which leaves it to you to record what you changed. The Claude Managed Agents primitive holding these settings is the Environment.